One question with 5 subparts counts as 5 questions, which is over the allowance of 2-3 answerable prompts per turn. The practical check is the screen: if the user has to scroll to answer, the batch is too large. Structured questions answered with a tap are favored where they are possible. This batch-size rule governs how Claude is to pace setup under the `cold-start-interview` skill of corporate-legal, a plugin published in Anthropic's claude-for-legal repository.